To tell whether a Claude Academy query is staying away from Google Cloud and the search service, check beneath the search box while searching. If "Search finds the most relevant pages for what you're looking for" doesn't appear there, the text isn't sent to either one. This can occur when someone is signed in and meaning-based (semantic) search isn't available for their organization. Results then come from keyword matching alone, which is also the fallback during times the service is unavailable.